**How to draft the narrative of a Clinical Trial Forecast report**

These steps follow the report style guide (`prompts/STYLE_GUIDE.md`) of the clinical-trial-forecast skill in Anthropic's anthropics/life-sciences repository. The narrative is the part of the report that follows the stages of the simulation model behind the trial's probability of success.

1. **Open with the effect waterfall.** This figure has a sequence of bars: phase 2 delta, selection correction, haircuts, retention, true phase 3 effect and observed. The stages that follow take the order of those bars.

2. **Start each section and paragraph in plain language.** The first sentence says what is being established and why it matters, and it comes before any number. A reader should always know which trial a number comes from and why it is raised.

3. **Ground each stage with exactly four bullets.** The labels are Anchored on, Model choice, Why not and Swing, each used once. If several sources anchor the stage, put them in the stage's table instead of repeating a label.

4. **Keep paragraphs to one point in 2–4 sentences.** When a paragraph passes five sentences or holds more than three numbers, split it or move the numbers into a table.

5. **Tabulate 3 or more comparable numbers.** Write a short paragraph under every table that says what each row contributes and why it carries the weight it does. Break a table wider than about 7 columns into two stacked tables so that it fits a page.

6. **Give every figure a takeaway.** The caption states in one sentence what the reader should take from the figure. Drop any figure that has no such takeaway.